Auth0 takes the accepting role in MCP Enterprise-Managed Authorization through its Cross App Access for Resource Apps feature. It validates ID-JAGs (Identity Assertion JWT Authorization Grants, the tokens an MCP client obtains from an enterprise identity provider) when they come from an external OIDC or SAML enterprise connection. The feature is in early access, and it is offered on three Auth0 plans: Enterprise, B2B Pro, and B2B Essential.